**Decision guide: tool result or user message for Claude `search_result` blocks**

A retrieval-augmented generation (RAG) application on Claude Platform hands its documents to the model as `search_result` content blocks, each with a `source`, a `title` and text content. The Messages API offers two places to put them.

**Put them directly in the user message when the content is already in hand.** This top-level placement fits four situations:

- Your own search infrastructure fetched the content before the call to Claude.
- You cached results from an earlier query and want to reuse them.
- An external search service supplied the content.
- You are testing or developing.

**Return them from a custom tool when content has to be fetched at runtime.** The tool retrieves the text, and the blocks travel back inside a tool result.

**Check the product first.** Managed Agents accepts search results only in tool results, so top-level placement is a Messages API option.

Citation behavior does not separate the two Messages API routes. On a supported model such as `claude-opus-5-6`, information taken from a search result is cited automatically whichever way the block arrived, as long as it carries `"citations": {"enabled": true}`.

A conversation can also mix the routes. Each citation has a `search_result_index`, an integer starting at 0 that points to the cited result. It counts every `search_result` block in the request in order of appearance, across all messages and tool results. If the first user message holds two results and a later tool result holds one, the indices are 0, 1 and 2, and the tool's result is number 2.